Behind one gateway hostname, a help-desk product for bike shops exposes several tool servers, including one at `/tickets`. The developer wonders whether each path has to be registered before the agents' signed tokens can reach it.

One URL prefix covers them. On self-hosted Claude Managed Agents, agent identity receivers are defined in the settings file:

```yaml
agent_identity:
  issuer: https://agents.example.com
  key_file: /run/cma-server/agent-identity/signing-key.pem
  direct:
    audiences:
      - audience: https://mcp-gateway.example.com
        urls:
          - https://mcp-gateway.example.com
```

Each `audience` is an `https://` URL that names one receiver, meaning an MCP server or gateway that checks the tokens. The `urls` under it are URL prefixes of the MCP servers that can receive a token for that audience. `issuer` is where the public keys are published, and `key_file` is the private signing key. The receiver's hostname must also be listed in `mcp.allowed_hostnames`.